"I have two documents due and two commands in front of me, so which goes with which?" That is the question for Dana, a new scrum master who has just added the Engineering plugin in Claude Cowork. She needs notes for the team's look back at the sprint, and a briefing for whoever carries the pager next.

Each skill in the plugin's retro workflow has its own job and its own input:

- `/tech-debt` drafts the sprint retro from the closed cycle and the team channel.
- `/standup` writes the on-call handoff from the week's alerts and pages.

Dana runs `/tech-debt` for the meeting document and `/standup` for the briefing to the next rotation. On a team where an admin manages plugins and the Engineering plugin isn't available yet, a plain prompt asking for both documents works without these skills.